**Decision guide: where should Claude Code run while you are away from your desk?**

Start by asking which machine should do the work.

**The cloud.** Choose Claude Code on the web when a task is long and needs little steering, or when it should go on while you are offline. These cloud sessions are Anthropic-managed by default, and they continue after you disconnect.

**Your organization's infrastructure.** Choose a self-hosted environment when a cloud session must run inside your network. This option is for Team and Enterprise plans, and setup consists of deploying runners. To use it, start a cloud session and pick your organization's environment.

**A remote machine you can log in to.** Choose an SSH session when the code sits on a dev box, a cloud VM, or any other machine you reach with `ssh`. Add an SSH connection, open the **Code** tab in Claude Desktop, start a session, and select that machine. SSH sessions also fit tasks that can keep running after you close your laptop. Running the CLI directly on the remote machine is the alternative.

**Your own machine.** Choose Remote Control when Claude should run locally in the CLI, Desktop, or VS Code while you steer in-progress work from another device. Run `claude remote-control` or `/remote-control`, then start or drive the session from claude.ai/code or the Claude mobile app.

A phone gives you a way to reach two of these options. The Claude app for iOS and Android is meant for starting and monitoring tasks away from your computer: it offers cloud sessions, and it reaches local sessions through Remote Control.